**I assumed Claude Desktop on Claude for Government encrypts chat history with Keychain or DPAPI, the way it does connector tokens. Is that right?**

That assumption is wrong. Operating system encryption (macOS Keychain on Mac, DPAPI on Windows) protects connector credentials such as OAuth tokens, but it does not extend to conversation content. Claude Desktop does not encrypt its locally stored conversation files at all, so encryption at rest comes only from the workstation's full-disk encryption, such as BitLocker, FileVault, or LUKS.

Crash dumps matter here too. If the app crashes, it can leave an unencrypted crash dump in the application data directory, the per-user folder where conversations are kept, and that dump can contain conversation text or a credential.